Three routes exist for changing how Anthropic's claude-for-legal Product Counsel Plugin treats a company's positions: running setup again, editing the configuration by hand, or asking a skill to record a new position. The skills prompt such changes by pointing out when an output fell back on a default worth tuning, so the configuration gets better over time. Plugin updates leave it in place. This configuration is called the practice profile, and its location is:

```
~/.claude/plugins/config/claude-for-legal/product-legal/CLAUDE.md
```